**Seven scripts that validate a Claude plugin marketplace locally**

Seven bash scripts, run in numeric order, check a Claude plugin marketplace on a local machine. The sequence opens with `00-detect-changes.sh` and continues with `11-validate-invariants.sh` and `20-validate-cli-marketplace.sh`. After those come `30-validate-cli-external.sh`, `40-validate-cli-local.sh` and `41-validate-aux-files.sh`, and `90-report.sh` runs last. All of them live in `$ACTION_PATH/scripts/`, where `ACTION_PATH` points to `.github/actions/validate-plugins`, the home of the `validate-plugins` action in anthropics/claude-plugins-community.